Developers at Kwame's company sign in to Claude Code through a Claude apps gateway. Now and then a request goes out and no reply even begins, and Kwame, the platform administrator, wants a timer aimed at exactly that silence.

Claude Code calls it the first-byte deadline: it aborts a request when no response headers arrive after the request is sent. In a Claude apps gateway session the deadline is opt-in, and setting `CLAUDE_STREAM_FIRST_BYTE_TIMEOUT_MS` is what turns it on. The same variable sets the deadline's length:

```bash
export CLAUDE_STREAM_FIRST_BYTE_TIMEOUT_MS=180000
```

A few of his contractors use the direct Anthropic API, where the deadline already runs. If they leave this variable unset on such a connection, `CLAUDE_STREAM_IDLE_TIMEOUT_MS` and `CLAUDE_BYTE_STREAM_IDLE_TIMEOUT_MS`, which set the streaming watchdogs' timeouts, change the first-byte deadline too.